Citation provision relevance tracks how often a Claude customer support agent offers links or sources and how relevant they are. The target is relevant sources in 80 percent of those interactions where additional information could be beneficial. Topic adherence, a second task metric, measures how well Claude stays on its subject. For a car insurance chatbot, the target is that 95 percent of responses relate directly to car insurance or to the customer's specific query.